A screenwriting tool saves each brainstorming session when the writer closes it. Occasionally the saved file holds the long, unsummarized history even though the app had requested a summary moments earlier. The chat loop ended first and the result was dropped.

Background compaction on Claude Platform (beta header `compact-2026-09-04`, select models) runs the summary request alongside the conversation, so it may still be unfinished when the loop exits. The Python program should then wait for it and swap before saving or continuing:

```python
if pending is not None:
    summary = pending.result()
    if summary.stop_reason == "compaction":
        history[:sent] = [{"role": "assistant", "content": summary.content}]
executor.shutdown()
```

`pending` is the `Future` returned when the compaction request was submitted to `executor`, a `ThreadPoolExecutor`, and `sent` counts the messages that request held. Calling `pending.result()` waits for the response, so the summary reaches the history that gets saved.